**Automatic prompt caching**

Automatic caching is a way to use prompt caching on the Claude Messages API without choosing the cache point yourself. You put one `cache_control` field at the top level of the request, and the API places the cache point for you. Prompt caching stores the request's prefix, the part up to the cache point, so that reading it again costs far less. The alternative is marking the point by hand, for example by putting `cache_control` on the last tool in the tools list.